# Reading a file's metadata in the Claude API

Get File Metadata is the Claude API endpoint that retrieves information about a file. It belongs to the beta files part of the API reference and is called with `GET /v1/files/{file_id}`. The request identifies its target through one path parameter, `file_id`, a string that holds the ID of the File.

What comes back is a `BetaFileMetadata` object. A successful call (HTTP 200) for a PDF can look like this:

```json
{
  "id": "file_011CNha8iCJcU1wXNR6q4V8w",
  "created_at": "2025-04-15T18:37:24.100435Z",
  "filename": "document.pdf",
  "mime_type": "application/pdf",
  "size_bytes": 102400,
  "type": "file",
  "downloadable": false,
  "expires_at": "2025-05-15T18:37:24.100435Z",
  "scope": {
    "id": "id",
    "type": "session"
  }
}
```

Nine top-level fields appear in this example. The file is identified by `id` and named by `filename`. Its format and size are given by `mime_type` (`application/pdf`) and `size_bytes` (102400). The object's `type` is `"file"`, and `downloadable` is a boolean that is `false` here.

Two fields carry timestamps: `created_at` and `expires_at`. Both are strings written with a date, a time with fractional seconds and a trailing `Z`, as in `2025-04-15T18:37:24.100435Z`.

The last field, `scope`, is the only nested one in the example. It is an object with its own `id` and its own `type`, which is `"session"` in this response. A parser must therefore keep two `type` values apart: the top-level one is `"file"`, and the one inside `scope` is `"session"`. The same care applies to `id`, which occurs at both levels.